Amara's monthly report counts how often administrators reconfirm their sign-off on a security safeguard without altering the verdict. The total looks too low: a colleague insists he re-saved three of them, yet only one shows up.

Her filter is too narrow. In the `org_security_control_attestation_updated` activity from the Compliance API (`GET /v1/compliance/activities`), the action `renewed` means an administrator saved the attestation again with the same status. Such a save can also be recorded as `changed`. That action means an administrator replaced the attestation, either with another status or, when `status` and `previous_status` are equal, with the same one.

To catch every reconfirmation, she counts both shapes:

```python
same = a["action"] == "renewed" or (
    a["action"] == "changed" and a.get("status") == a.get("previous_status")
)
```